Read-only queries, capped by a time and size budget, are the job of an optional analysis delegate that supports performance questions from store staff or sellers. Such questions include how the store is pacing relative to a comparable period, which segment was behind a shift, and the reason a metric changed. Answering them is one capability of the merchant agent in Claude for commerce, the open-source blueprint for commerce agents on Claude.